The chart called `cma-server` has two jobs in a Kubernetes deployment of self-hosted Claude Managed Agents. First, it applies the database schema to your PostgreSQL database, which lives outside the chart. Second, it runs two servers behind a Kubernetes Service. Its resources go in a namespace that carries the same name, `cma-server`. The chart comes in the release archive alongside `cma-sandboxes`, which runs the dispatcher and the sandbox pods.